`.env.event` is the file an Agent Battle host edits to point the public `cwc-workshops/agent-battle` repo at their event. Agent Battle is Anthropic's workshop where Claude Managed Agents drive Minecraft bots. The file sets three values:

```bash
EVENT_URL='https://agent-battle-tokyo.fly.dev'
LEADERBOARD_KEY='devkey'
MC_SEED='611578087908456433'        # any number; same for everyone
```

`MC_SEED` can be any number, provided everyone uses the same one. After the host commits and pushes, participants who clone the repo receive these settings automatically and export only their own `ANTHROPIC_API_KEY`, `PARTICIPANT` name and `MINECRAFT_EULA=accept`.